**Q: I passed `--agent-proxy-url` to the Claude Code self-hosted orchestrator and expected spawned runners to inherit it automatically. Don't they?**

Your `spawn-runner` hook has to pass it along. The orchestrator hands the self-hosted Agent Proxy URL to the hook in `SELF_HOSTED_RUNNER_AGENT_PROXY_URL`, and the hook must set that variable on each runner it starts. The flag wins over the same variable in the orchestrator's own environment, and an unusable URL makes the orchestrator exit at start.

`--no-agent-proxy-session-tokens` follows the same pattern. It is off by default and has the spawned runners register directly. The hook receives it as `SELF_HOSTED_RUNNER_NO_AGENT_PROXY_SESSION_TOKENS` and must likewise set it on every runner. Self-hosted environments are in public beta on Team and Enterprise plans.